The control hierarchy in the Model Context Protocol (MCP) specification, version 2026-07-28, summarizes the three server primitives by who controls each one. Prompts are user-controlled, Resources are application-controlled, and Tools are model-controlled. In practice, a user chooses to invoke a Prompt, the client attaches and manages Resources, and Tools are exposed to the language model so that it can take actions.